# Deployment review: a custom Claude for M365 manifest for Vertex AI and Bedrock

**Proposal.** An administrator plans two third-party platform deployments of Claude for M365, the Claude add-ins for Office apps. One uses Vertex AI and the other uses Bedrock. A third-party manifest carries the organization's configuration in the query string of its URL, and the Vertex AI draft puts the OAuth client secret there.

**Finding 1: remove the client secret from the URL.** Credentials normally go to the services they sign in to, but one placed in the manifest URL's query string also arrives at Anthropic's server at `pivot.claude.ai` on every load and is recorded in request logs. A Vertex AI sign-in separately returns Google's one-time authorization code to that host in the query string, where logs can record it. Without the client secret, the code cannot be exchanged for a token, so the secret must stay out of the query string.

**Finding 2: describe Bedrock accurately.** The user's Entra ID token goes to AWS, which trades it for short-lived credentials.

**Finding 3: the claim "no traffic to `claude.ai`" is wrong.** Every deployment asks `claude.ai` which features to show. These feature-flag requests include the device identifier, the Office app, and the Entra ID tenant ID when the user is signed in to Office. The email address, account ID, and organization ID are added with a Claude account sign-in. Every deployment also sends a usage event for each feature variant shown, and a Claude account sign-in sends each variant directly to Anthropic as well, with the organization ID.

**Finding 4: expect test requests.** The add-in sends short requests to check which models and features the endpoint supports, such as web search and code execution. They have no add-in name, device identifier, session ID, or account ID.